**Q: Can an organization stop members from letting Claude run in Cowork with no approval prompts, and is that change logged?**

Yes on both counts. The Cowork mode in question is called "Act without asking", and it lets members have Claude act without asking for approval. It can be turned on or off for the organization as a whole. After it is disabled, members can no longer let Claude act without asking for approval. The Claude API's compliance activities feed (`GET /v1/compliance/activities`) records the switch-on as `org_cowork_act_without_asking_mode_enabled` and the switch-off as `org_cowork_act_without_asking_mode_disabled`. Don't confuse these with the activities for Cowork's "Auto" mode, which have their own types.